A platform team may want Claude Code kept out of `.env` files and the `./secrets` folder while routine git and test commands run uninterrupted. Both goals are met with permission rules in managed settings, the administrator-deployed configuration. Listing `"Read(.env*)"` and `"Read(./secrets/**)"` under `permissions.deny` shuts out Claude's file tools and, by default, sandboxed shell commands too. Adding `"WebFetch"`, `"Bash(curl *)"` and `"Bash(wget *)"` to the same list blocks that tool and the usual forms of those two commands. To skip the prompt for trusted commands, put entries such as `"Bash(git *)"` and `"Bash(make test)"` under `permissions.allow`.